Legal summarization is a Claude Platform use case in which Claude, Anthropic's large language model (LLM), condenses legal documents into summaries. The work has three parts: summarizing the documents, extracting their key information, and expediting legal research. Teams apply it to streamline contract review, litigation prep, and regulatory work, with the aim of saving time while keeping legal processes accurate.